**Rules, mode or directories: which fields to supply in the TypeScript Agent SDK**

A list of rules always travels with a `behavior`: supply `rules` as a `PermissionRuleValue[]` and choose `addRules`, `replaceRules` or `removeRules`. Changing the permission mode takes a `mode` of type `PermissionMode` under `setMode`. Directories are plain strings in a `directories` array, used by `addDirectories` and `removeDirectories`. A `destination` accompanies each one.

```typescript
{
  type: "replaceRules",
  rules: [{ toolName: "Artifact" }],
  behavior: "ask",
  destination: "projectSettings"
}
```

Objects built this way are members of the TypeScript Agent SDK's `PermissionUpdate` union.